To gather Zoom Video SDK cloud recording control on Windows in one place, the partner-built Zoom plugin in Anthropic's `knowledge-work-plugins` repository defines a class with `StartRecording()`, `StopRecording()`, `PauseRecording()` and `ResumeRecording()` for control, `CanStartRecording()` and `IsRecording()` for status, and `OnRecordingStatus()`, which the app's `IZoomVideoSDKDelegate` calls. Its header includes `<windows.h>` and `zoom_video_sdk_interface.h` and uses the `USING_ZOOM_VIDEO_SDK_NAMESPACE` macro. The class is `RecordingManager`, constructed from an `IZoomVideoSDK*`:

```cpp
RecordingManager::RecordingManager(IZoomVideoSDK* sdk)
    : m_sdk(sdk)
    , m_recordingHelper(nullptr)
    , m_isRecording(false) {
}
```